**Claude ignores my tool, and my own code rejects its calls. Which lessons help?**

*I've got two annoyances with the Messages API: the tool I defined doesn't get chosen, and my app throws out some of the calls that do arrive. Does Claude Academy have anything on this?*

Look at the "Reliable calls" group, which opens the Claude Academy course "Tool use with the Messages API". It contains two lessons, and their titles match your two problems. "Creating tools that Claude picks" is the one for getting your tool selected. "Strict tool use: Stop rejecting your own calls" is the one for calls that you end up turning away. They appear in that order, ahead of the lessons on parallel and streamed tool calls.